`client.beta.sessions.create` in the Claude Python SDK takes an `async_tools` argument. Passing `{"type": "enabled"}` produces a Claude Managed Agents session with async tools, meaning the agent can go on working and answer messages while its tool calls run.

```python
session = client.beta.sessions.create(
    agent=AGENT_ID,
    environment_id=ENVIRONMENT_ID,
    async_tools={"type": "enabled"},
)
```

This call is the only place where a directly created session gets the setting. It is fixed from then on, and no session update can turn async tools on or off.